**On a Mac I can watch srt's denials as they happen, can't I?**

You can. On macOS, Anthropic Sandbox Runtime (srt) taps into the system's sandbox violation log store, which provides real-time notifications with detailed information about what was attempted and why it was blocked. Claude Code uses the same mechanism for its violation detection. To view violations live, stream the log entries for `sandbox-exec`, the native macOS sandboxing primitive that srt uses:

```bash
# View sandbox violations in real-time
log stream --predicate 'process == "sandbox-exec"' --style syslog
```